**AccuWeather® in the Claude marketplace**

The Claude marketplace lists a plugin called AccuWeather®, which can be added to Claude and is summarized in a single line: "Hyper-local forecasts & alerts." According to its listing, the plugin provides hyper-local weather forecasts along with real-time alerts and detailed updates.

Those two themes, forecasting and alerting, organize the rest of what the listing describes. On the forecasting side, the plugin gives access to three time scales. The shortest is the Minute-by-Minute® precipitation forecast. Beyond that come hourly forecasts, and then daily forecasts. On the alerting side, it gives access to severe weather notifications.

Four named features are offered for monitoring the weather as it stands now and as it is expected to develop:

- MinuteCast®
- RealFeel®
- RealFeel Shade™ Temperature
- live radar

The listing presents these as a way to "monitor current and upcoming conditions wherever you are." RealFeel® and RealFeel Shade™ Temperature appear there as two separate items, so a complete account of the plugin's features names both. Similarly, Minute-by-Minute® and MinuteCast® are two distinct marks: the first is attached to the precipitation forecasts that the plugin gives access to, while the second is named among the monitoring features alongside the live radar.